A studio is building an interactive fiction game in which Claude Sonnet 5.5 narrates. Refused requests are retried from the client side on Claude Sonnet 5. The developer wonders what will remember, three player moves later, that Claude Sonnet 5 took over the story, and considers adding a flag to each save file.

Client-side fallback on Claude Platform has its own mechanism for this, called fallback state. After a fallback model (the model that picks up a refused request) has answered, the fallback state keeps the following turns on that model. In the game, that means later moves continue on `claude-sonnet-5`, the only permitted fallback model for Claude Sonnet 5.5.

The names are easy to mix up. Fallback state belongs to client-side fallback, while server-side fallback reaches the same result through sticky routing.